**Q: I opened a model formatted with the 3-statement-model skill's defaults and there are colored fonts as well as colored backgrounds. Is there a logic to reading them?**

There is, and each carries a different message. The 3-statement-model skill in Anthropic's anthropics/financial-services repository uses font color to signal what a cell is: an input, a formula or a link. Fill color signals where you are: a header, data or a check.

In the default palette, blue `#0000FF` text marks an input, black text a formula, and green `#008000` text a cross-tab link. A dark blue `#1F4E79` background marks a section header, while medium blue `#BDD7EE` marks a check row or key total.